**If I share a Claude Doc with a contractor at another company, can they download their own copy?**

In most cases, yes. On December 2, 2026, Anthropic announced that people you share a doc with in Claude Docs can export most of those docs, whatever access level they were given. The change explicitly covers people outside your organization, so an invited contractor from another company is included. The announcement says "most" shared docs, which means it does not promise that every doc can be exported. For a doc that can be, the recipient clicks Export and chooses a file format.